**When `model` and `environment_id` are checked**

`model` (the default model for sessions) and `environment_id` (where sessions run) are checked by the Claude Tag API only at the moment that they are written. If the model or the environment changes afterward, responses keep returning the stored value. A read therefore shows what was saved and isn't a fresh check of it. The Claude Tag API is a beta feature for Claude Enterprise organizations only.